**A classifier stopped early, or billed more than its limit**

Two surprises in Claude Approvals (public beta, Team and Enterprise plans) trace to the same setting. A large pull request may get no answer from a custom classifier when the spending limit is below $5, because the run can be cut off first. A bill may also exceed the limit, since the cutoff is based on estimated spend. The setting behind both is `cost`, written in whole US dollars under `budget` in the classifier's `def.yml`.

```yaml
budget: { cost: 5 }
```